A retired librarian wants Claude to follow a standing rule for a certain kind of request, but she has no wish to create folders or edit files herself. She wonders whether she can simply say what she wants.

She can. What she is after is a skill, a folder of written instructions that Claude follows when a job calls for it, and she can request one in an ordinary Claude chat. A simple first try has one rule that is easy to check:

```
I want you to make a skill where every time I ask you to describe a dog, you write a description where every word starts with the letter A.
```

Claude may save the skill straight away. If Claude can't save skills for her, she can ask it for a step-by-step guide instead.